**What tends to go wrong across Android, iOS, macOS, and Unity**

Before a launch review, a release manager at a multiplayer game studio is asked to fill in a risk register. The studio's video chat runs on the Zoom Video SDK in a Unity game and in companion apps for Android, iOS, and macOS. She needs to know which breakages to expect.

The guide "Native Video SDK Multi-Platform Delivery", in the partner-built Zoom plugin from Anthropic's knowledge-work-plugins repository, names four failure modes to plan for in advance:

- A feature mismatch between a wrapper and the native SDK, especially on Unity.
- Event naming that drifts across SDK versions.
- Token claim changes that break only one platform.
- Permission or regression differences from one OS release to another.

The Unity warning applies directly to her studio's game. The guide's delivery model also recommends version-locking each platform release, running compatibility checks before rollout, and keeping per-platform fallback plans for renamed or deprecated APIs.